**With the Upwork plugin for Claude, payments and contracts still live on Upwork itself, correct?**

Correct. The Upwork plugin's listing in the Claude marketplace divides the work in one sentence: "Claude handles the drafting and matching, while hiring, contracts, and payments stay on Upwork." By that description, Claude's part is preparing drafts and matching, and three things remain on the Upwork platform: hiring, contracts and payments. The plugin does let clients manage contracts through Claude, and it includes a tool named `upwork__end_contract`, but the listing still places the contracts themselves, along with hiring and payments, on Upwork.